**Q: My rent, insurance and phone bills come in again and again. Since the ap-processor skill codes them automatically, I figure it also clears them for payment. True?**

Only the first half is true. The ap-processor skill in Anthropic's small-business plugin has coding rules saying that recurring vendors such as rent, insurance and the phone bill code themselves reliably and should. Those bills do not approve themselves for payment. The rules put the distinction this way: "Recurrence is evidence about the account code, not consent to spend." That fits the plugin's general promise that nothing sends, posts or gets paid without your say-so.